Months after deployment, Yuki needs to swap one of the files that her self-hosted Agent Proxy for Claude Code reads from a Kubernetes Secret. That Secret also holds another file the pod uses, and her first idea is to delete it and recreate it under the same name.

The procedure works with a second Secret instead:

1. Create a new Secret with the new file and each other file that the pod reads from the old Secret.
2. Point the pod at the new Secret.
3. Wait for the rollout to finish.
4. Delete the old Secret once the `API:` line of `doctor` passes and a session works through the proxy.

Both conditions in the last step must hold before the old Secret goes. If the file is a private key, she keeps it away from `kubectl apply` and `--from-literal`.